**knowledge-synthesis skill: listing by source as an anti-pattern**

The knowledge-synthesis skill in Anthropic's enterprise-search plugin (knowledge-work-plugins repository) keeps a list of anti-patterns, practices Claude should avoid. One is listing results source by source, illustrated as "From ~~chat: ... From ~~email: ... From ~~cloud storage: ...". The `~~` names are placeholders for whichever tools are connected. The matching positive instruction is "Group by topic, not by source".